**`install_on_tablets`: an MCP Python SDK tool that reports after each step**

`install_on_tablets` is an example tool, written with the MCP Python SDK, that installs a software version on 12 tablets one at a time. It finishes one tablet, sends a progress update saying how many tablets have the new version so far, and moves to the next. Each `install` call takes about a minute, so Claude Code hears from the tool often enough to keep waiting.

```python
from mcp.server.mcpserver import Context

@mcp.tool()
async def install_on_tablets(version: str, ctx: Context) -> str:
    """Install a software version on all 12 tablets."""
    for tablet in range(1, 13):  # tablets 1 to 12
        await install(version, tablet)  # takes about a minute
        await ctx.report_progress(tablet)  # send a progress update
    return "All 12 tablets have the new version."
```